**Q: I spotted something called Steadybit while browsing Claude plugins. What is it supposed to do?**

Steadybit is a plugin listed in the Claude marketplace, at claude.com/marketplace/plugins/steadybit. Its listing names four things that it lets you do in Steadybit. You can explore your systems, assess how reliable a service is, design chaos experiments and run them, and explain experiment runs. The listing's own summary reads: "Explore your systems, assess service reliability, design and run chaos experiments, and explain experiment runs in Steadybit." The page also carries an "Add to Claude" link, which opens in a new tab.